`user.interrupt`, when sent to a Claude Managed Agents (beta) subagent thread blocked on `requires_action`, closes each of the thread's pending tool calls with an error tool result. The text reads "Tool execution was interrupted before completion. Please retry." The platform then re-emits `session.thread_status_idle` with `stop_reason: end_turn` directly, and the model is not sampled.